Response quality can fall as an LLM's context grows, and context windows are finite, so material left over from an earlier subtask has a cost when later subtasks have no use for it. Anthropic's remedy is to hand such work to subagents, each of which works in a clean context of its own that holds its specific task. The buildup of irrelevant information that this isolation guards against is what Anthropic's January 23, 2026 article "Building multi-agent systems: When and how to use them" calls context pollution.